The Calendly listing in the Claude marketplace includes three tools about a user's availability, each with the `availability-` prefix:

```
availability-list_user_availability_schedules
availability-get_user_availability_schedule
availability-list_user_busy_times
```

Two names refer to user availability schedules, one listing them and one getting a single schedule, and the third refers to the user's busy times. Availability tools for Event Types appear separately in the same listing, under the `event_types-` prefix.